**Q: I keep a close eye on prompt size. If I add sample inputs to my Claude tool definitions, how many tokens am I signing up for?**

Tool use examples, the `input_examples` array on a Claude API tool definition, add to your prompt tokens. Count about 100 tokens for an example with a few flat values, such as `{"location": "San Francisco, CA", "unit": "fahrenheit"}`, and about 200 for one with nested objects.

Those figures are per example, so multiply by how many you include. Three flat examples come to roughly 300 tokens, and two nested ones to roughly 400. The numbers are approximate. In exchange, Claude sees when to include optional parameters, which formats to use and how to structure nested inputs.